**From `azure-key-vault-role.json` to an assigned role**

`azure-key-vault-role.json`, shipped in `iam/` with self-hosted Claude Managed Agents, becomes the server's permission on Azure Key Vault in three steps:

1. Replace `SUBSCRIPTION_ID` in the file.
2. Create a custom role from it.
3. Assign that role, on the key vault, to the identity that the server runs as.

The role covers the whole key vault, so use one dedicated to the deployment. Before you rely on it, run the secret manager check where the server runs. On a host, that is:

```bash
./cma-server validate-store -config /etc/cma-server/config.yaml
```